From habit, a reviewer drafts a comment on an `ant` CLI pull request saying that the code trusts the server's reply without checking it and should be more defensive.

`REVIEW.md` in anthropics/anthropic-cli tells her to drop it. Reviewers don't report a missing runtime check of an API response, a missing runtime type check of input the caller's types cover, or missing client-side validation, and they don't suggest one as an idiom or for robustness.

Two exceptions remain reportable. One is a value that decides a security or permission question. The other is reading into an error body that may not be an object, where that read would otherwise throw, though the fields it reads still pass through as-is.

The same "Don't report these" list also excludes what an application can do to its own process, credentials or telemetry.